**Q: We use an answering service, and the on-call person changes a lot. Am I right that the Kauneonga plugin can handle that change from inside Claude, and not only show us messages?**

Yes, that's right. The Kauneonga plugin, an Anthropic-verified plugin from Kauneonga LLC in the Claude marketplace, lists three things you can do with your answering service from Claude. You can check your messages. You can set up follow-up To Dos. And you can update who's on call and how they're reached, so both the on-call person and the way to contact that person can be changed.

One condition applies to all three tasks: you work with your own client portal login.